**Claude Duet told me a task looks finished, but it hasn't been closed out. I thought it marked things complete by itself?**

That step belongs to you. Claude Duet may suggest that a task looks finished, but only you can mark it as completed. To see what's in progress, open the **Tasks** tab, which shows what Claude Duet is working on and highlights the tasks that need your input. The main thread stays quieter, and Claude Duet posts there when a task is done or when it needs a decision from you. This describes the research preview, available by invitation on Pro, Max, and Ultra plans in the US, India, Indonesia, Brazil, and Japan, where features can change.